A developer calling Claude through Amazon Bedrock (bedrock-runtime) can log, annotate or time requests with interceptors on the SDK client, whichever model the call uses. The same holds on Amazon Bedrock, on Microsoft Foundry and on Claude Models on Google Cloud (Google managed). The feature is Anthropic SDK middleware, and across this group of four platforms exactly one API is listed as supporting it: the Messages API, with status Available. Beta middleware support for Managed Agents is listed for a different group, which includes the Claude API.